**Q: I'm new to Anthropic's financial-services repo. Is there anything in there that helps me prepare for one company's upcoming earnings?**

A: Yes. The `anthropics/financial-services` repository on GitHub includes a partner-built S&P Global plugin, and one of its skills, `earnings-preview-single`, produces an equity research earnings preview for a single company. The skill lives in the folder `plugins/partner-built/spglobal/skills/earnings-preview-beta`. It analyzes four things: the company's most recent earnings transcript, the competitor landscape, valuation and recent news. The result is a concise, professional report delivered as one self-contained HTML file, meant to fill 4-5 pages when printed. The plugin's README says its skills are provided as-is, that outputs and data are not guaranteed to be correct, and that LLM-generated output should always be verified.